A script that works with workspace roles through Claude Platform's Admin API may need the role whose holders are restricted in the Claude Console but not in the API. In the Console, those members can't manage Claude Managed Agents deployments, open memory stores, or open or start sessions, and the Files page won't let them download or delete files. The role's display name is Workspace Limited Developer, yet its Admin API value uses a different word: `workspace_restricted_developer`.